Dmitri runs a nightly Claude Code job that reviews a game studio's build scripts. He believed he had capped how large each conversation could get, until this turned up in the job's error output:

```text
CLAUDE_CODE_DISABLE_1M_CONTEXT is set, but the 200K limit isn't enforced for <model>
```

Setting `CLAUDE_CODE_DISABLE_1M_CONTEXT=1` normally makes auto-compaction hold sessions on 1M-context models to a 200K window. The warning means that no compaction threshold caps this session at or below 200K, so the conversation can grow past that size.

What Dmitri does next depends on what he wants. To enforce the cap, he sets `CLAUDE_CODE_AUTO_COMPACT_WINDOW=200000` in the environment, or sets `autoCompactWindow` to `200000` in his settings, and auto-compaction then compacts at the 200K boundary. To let the session use the model's full window, he unsets `CLAUDE_CODE_DISABLE_1M_CONTEXT`. The warning reports only that the limit isn't being enforced.